A business reporter at a regional newspaper fears that an AI research assistant will make up a revenue number when the real one is hard to find. She asks what evidence exists on that point.

Anthropic reported an internal research test of Claude Opus 5.5 on November 12, 2026. The model wrote reports on a company's quarterly performance using only a saved snapshot of the web, in which the company's earnings release was hard to locate. An automated grader checked every figure and quote against the pages in that snapshot, and a report failed if even one figure or quote was invented. Across effort settings, which govern how long the model thinks, 16 of Opus 5.5's 18 reports passed.

The test was Anthropic's own, and two of the reports did not pass under that strict rule.